# Troubleshooting: The `mcp-server-dev` Skills and Local MCP Servers

The `mcp-server-dev` plugin is a set of agent skills for building Model Context Protocol (MCP) servers. These entries cover installing the skills and sharing a local server.

### The skills are not yet available in Claude Code

Installation takes two commands, in this order:

```bash
/plugin marketplace add anthropics/claude-plugins-official
/plugin install mcp-server-dev
```

### My coding agent is not Claude Code

The skill files use the open Agent Skills format and work with any agent that implements it. Check your agent's skills or extensions catalog. The alternative is to clone the directories under `plugins/mcp-server-dev/skills` in the `anthropics/claude-plugins-official` repository into your agent's skills location.

### I copied only `SKILL.md`

Copy the `references/` folder too. Every skill in the plugin ships both parts, and the folder holds the auth flows, tool-design patterns, widget templates and manifest schemas that the agent reads on demand.

### Teammates have no Node or Python to run my stdio prototype

Local stdio is the path for prototyping, and its upgrade path for distribution is MCP Bundles (MCPB). The `build-mcpb` skill packages the local stdio server with its runtime as a single `.mcpb` archive, so people can install it without setting up either runtime themselves.

### I am unsure whether MCPB is the right path

Use MCPB when the server has to touch the user's machine. Reading local files, driving desktop apps and talking to localhost services all qualify.